**What a recipient sees after a Claude plugin is shared**

After a colleague on a Claude Team or Enterprise plan shares a plugin, the recipient receives the version the colleague currently has, though it looks grayed out until switched on. The colleague keeps the ability to end access whenever they choose. For a share addressed to named individuals, Claude lists the colleague as owner and generates a link that works for the people it was shared with. The recipient finds the plugin on their Plugins tab under Shared with you.